**A wrapper or hook that drops what the runner passes**

Self-hosted runners for Claude Code (public beta, Team and Enterprise plans) pass variables and file descriptors along, and a `command` hook or wrapper script can lose one, or launch an older Claude Code version. Filtering the log by the current session's ID may miss the evidence, because it can be filed under an earlier session. When an auto mode test (v2.1.341 or later on runner and session) logs no `auto mode server check` line, read everything since the last runner start for a `[runner:warn]` entry with `Claude Code started without`, and do what it advises.